A brewery-supply wholesaler is writing the provisioning script for a new Linux box. The box will run an ordering agent that recalls each customer's usual hops and malt, and the developer wants every directory in place before first boot of the service.

The recall comes from memory stores in Claude Managed Agents (beta on the Claude API). On a self-hosted environment, the wholesaler's worker process downloads each store beneath `/mnt/memory`. That parent directory must exist, and be writable by the user the worker runs as, before the worker starts:

```bash
sudo mkdir -p /mnt/memory && sudo chown "$USER" /mnt/memory
```

The owner needs to be the worker's user, which `"$USER"` matches when that user runs the command. Only the parent gets created; the worker makes each store's own directory. On macOS, skip this command: the root volume is read-only, so Macs need a separate setup using `/etc/synthetic.conf`.